**The Bundle I'm adding a credential to has no block rules at all. How can the Claude Tag API still return `credential_host_restricted`?**

The blocking entry doesn't have to live in that Bundle. On a credential request, the Claude Tag API (beta, for Claude Enterprise organizations) returns `credential_host_restricted` with status `400` when a domain entry blocks requests, or holds them for approval, to one of the credential's `allowed_hosts` or to its `auth.token_endpoint`. The error message calls the domain entry a "network rule".

That entry can be in any Bundle, even one that's attached somewhere else. It also counts when it blocks only some methods or paths rather than the whole host. The same code on a request for a domain entry is a separate case with its own message.